**Claude Code v2.1.301 and old VTE terminals**

Claude Code v2.1.301 and later skip two control sequences when they identify a terminal built on a VTE library older than 0.53. Such terminals print the ends of those sequences as visible text: `>0q` when Claude Code starts and `>4m` after it exits. Updating Claude Code to v2.1.301 or a newer version is the way to stop these stray characters from appearing.